`cma-server` is the `ant` CLI profile that `cma-server-admin login` writes for a self-hosted Claude Managed Agents server. A developer who also uses Claude Code should make sure that some other profile is the default. With `cma-server` as the default, Claude Code can send the developer's token to the Claude API. To use the login profile with `ant` commands other than `ant beta:worker`, the developer passes `--profile cma-server`.